**Q: I just started in sales and have zero finance background. I was told the company overview in S&P Global's Sales/BD tear sheet is written for people like me. True?**

That's correct. The Sales/BD reference in the S&P Global plugin's tear-sheet skill sets the standard that "A non-finance person should understand every sentence" of the Company Overview, and it rules out investor jargon. It gives two substitutions as examples: say "sells" rather than "monetizes", and say "yearly revenue" rather than "top-line CAGR". The overview is written in prose paragraphs, with the aim that a rep can read it and walk into a meeting with a solid grasp of the prospect.